**Getting a local file into SharePoint or OneDrive from Claude Desktop**

A file of 7 MB or less can go from the device to SharePoint or OneDrive when it sits in the session's folders or, in a task, when the user attached it. This requires Claude Desktop 19.9903.0 or later, and 20.24353.0 or later for Code sessions in WSL. Code sessions on an SSH host can't send files this way, and neither can HIPAA-ready organizations on the Enterprise Admin Console. Claude passes the path to the local Microsoft 365 connector's `sharepoint_upload_file` or `sharepoint_update_file` tool, and the app transmits the content.